# Worked example: backing out of a Claude Code plugin

Mara installs a Claude Code plugin named `deploy-helper` and signs in to the service behind its MCP server. Later she runs `claude plugin enable` for it, and the command prints `Review what deploy-helper can do`. That warning, which needs feature-flag fetching, lists broad permissions a plugin gives itself. One line shows that this plugin can run any shell command without asking. The list is also incomplete: it doesn't cover everything a plugin can run, such as MCP servers, and so it is no substitute for a review before installing. Mara doesn't accept the permission and decides to remove the plugin.

**Uninstalling.** In her shell she passes the same `--scope` that she installed the plugin at:

```bash
claude plugin uninstall deploy-helper --scope <scope> --prune
```

The optional `--prune` flag also removes auto-installed dependencies that no remaining plugin needs.

**Restarting.** Two Claude Code sessions are open in other terminals. Open sessions still run an uninstalled plugin, so she restarts both.

**Persistent data.** This was the plugin's only remaining installation, so by default the uninstall also deleted its persistent data directory. Passing `--keep-data` is one of the cases in which that directory is kept.

**MCP sign-ins.** The uninstall did not revoke the sign-in tokens for the plugin's MCP servers, and they can remain on her computer. The service she signed in to lists connected apps, so she removes Claude Code from that list.

**The marketplace.** The plugin came from a marketplace, the catalog Claude Code fetched it from. Mara has no trust in the marketplace's owner either, so she removes the marketplace as well.